**Q: A colleague mentioned that Anthropic has some kind of AI training aimed at scientists. What is it called and where do I find it?**

You are probably thinking of AI Fluency for Scientists, a Claude Academy course that is labeled beta. It lives at academy.claude.com/courses/ai-fluency-for-scientists. Claude Academy describes the course as a structured program that teaches you how to approach your work in an AI-fluent way. Its intended audience is working scientists in the life sciences, and most of its lessons are hands-on exercises that you carry out in Claude.